**Q: I've got 25 people whose chats I'd like to list through the Claude API. Can I pass them all at once, and where do I find their IDs?**

Not all at once. The `user_ids[]` parameter of `GET /v1/compliance/apps/chats` filters to chats created by specific users and takes at most 10 IDs per request, so 25 people need three batches. Leaving `user_ids[]` out makes the query org-wide instead.

You can enumerate user IDs with this endpoint:

```http
GET /v1/compliance/organizations/{org_uuid}/users
```

With `user_ids[]` present, keep the default `order_by` of `created_at`, because `order_by=updated_at` is rejected. Adding `updated_at.*` filters is deprecated and rejected after 2026-09-22.